**Q: Our team has 25 Agent Skills in one workspace. Can a single Messages API request carry them all, and will they work together or does only one win?**

A: They work together, but 25 is over the limit. The Claude API accepts a maximum of 20 Skills for each request, listed in the `skills` array of the `container` parameter.

Skills in the same request compose for complex workflows. For example, `xlsx` can cover data analysis while `pptx` covers the presentation, and a custom Skill can add your own domain logic. All of them run through the code execution tool, which the request must include.

Rather than filling all 20 slots, pick the Skills that the task involves. Including unused Skills impacts performance.